After dropping in a new release of Zoom's Linux library, Tomás sees his meeting recorder fail to compile on a line that fills in the join settings. The compiler says a member he has used for months no longer exists.

The Meeting SDK Linux guide in the Zoom plugin (partner-built, in anthropics/knowledge-work-plugins) lists struct field renames among the common breaking changes between SDK versions. Its example is a change of capitalization: `withoutloginuserJoin` becomes `withoutLoginUserJoin`. Code written against the older spelling looks like this:

```cpp
auto& params = join_param.param.withoutloginuserJoin;
```

Two mitigations are given. Tomás can wrap the line in `#ifdef` so that each spelling is compiled for the right version, or he can simply update the code to the new field name.